The `cold-start-interview` skill belongs to the `legal-builder-hub` plugin in the GitHub repository anthropics/claude-for-legal. It opens by offering to help the user find and install community legal skills, described as "things other lawyers have built and shared," and asks what kind of lawyer the user is so that it can recommend a starting pack. Next comes Part 0, two quick questions asked ahead of the practice profile. The first asks who will use the plugin day to day, and the second checks which connectors are connected. The skill says these answers shape how the plugin works, not what it can do.